Claude Tag lists a channel's routines when asked. Routines are the scheduled jobs Claude runs in a channel, such as checking the alerting dashboard for changes or posting the on-call handoff every Monday. Anyone in the channel can change a routine or disable it by naming it, which is part of managing Claude's standing work there.